**Q: A coworker told me the Moda plugin for Claude can make web pages as well as decks and ads. Is she right, and could I change the page afterward?**

She is right. Among the things that Moda's listing in the Claude marketplace says the plugin creates are "Websites and landing pages you can edit and publish." The phrase answers your second question too: once Claude has produced a website or a landing page with Moda, you can edit it, and you can publish it. Web work sits in the listing alongside presentations, sales documents, Meta ads and social posts, print materials, and animated content, as one of six groups of output.